A moving company's quote estimator has a Java test factory in which the server address is a maybe-present setting. The factory hands that wrapped value straight to the request builder, and an older overload passes `null` when nothing is configured. Both paths cause trouble after the upgrade.

In the Claude API Java SDK release for API version `2026-10-21`, the `HttpRequest` builder takes its base URL through `baseUrl(String)`. The `baseUrl(Optional<String>)` form is removed, and `baseUrl(String)` no longer accepts `null`. Skipping the call is no way out either, because `build()` throws `IllegalStateException` when the base URL is missing.

The factory should settle on a concrete string before calling the builder:

```java
String url = configuredUrl.orElse("https://api.anthropic.com");

HttpRequest request = HttpRequest.builder()
    .method(HttpMethod.GET)
    .baseUrl(url)
    .build();
```

Here `configuredUrl` is the app's own `Optional<String>` setting.